**Screen reader jumps back to the Claude Code prompt**

If you're reading earlier Claude Code output and your screen reader keeps jumping to the prompt, it is following the terminal cursor. Each time new text is written, Claude Code moves that cursor back to the prompt, and the screen reader goes with it. The fix is to stop your screen reader from following the terminal cursor while you read. NVDA users do this by pressing `NVDA+6`, then pressing it again to have the review cursor resume following.